Someone who wants to study evals (evaluations) both ahead of a launch and afterward can find a course arranged along that timeline. It opens with a part titled "Before launch", continues with one titled "After launch", and ends with "Quiz and next steps", for three parts in total. That course is "Introduction to evals", which Claude Academy offers at academy.claude.com.